**`thinking_tokens`, `output_tokens_details` and `fallback_credit`**

`thinking_tokens` sits under `output_tokens_details` inside the `usage` dictionary of the `Agent` tool's output. When present, it counts how many output tokens of the subagent's final API request were thinking tokens. Two keys in `usage` depend on the Python Agent SDK version. `output_tokens_details` needs v0.2.136 or later, which bundles Claude Code v2.1.228. `fallback_credit` needs v0.2.162 or later, which bundles Claude Code v2.1.285.

```python
"usage": {
    # ...
    "output_tokens_details": {"thinking_tokens": int | None} | None,
    "fallback_credit": Any | None,
}
```